To speed up reviews, a team that builds a bus-route assistant wants its pipeline to paste every `terraform plan` into the pull request. Before switching this on, the lead asks what reviewers will see there.

They will see the configured values themselves. What the team configures through the Anthropic Terraform provider (in beta) is stored in Terraform's state as plain text, and plan output shows those same values. A pull-request comment or a CI log that carries the plan therefore carries them too.

Two things change this picture. A value marked as sensitive is hidden from plan output, although Terraform still keeps it in state. A write-only argument, such as `token_wo` on `anthropic_beta_vault_credential`, is sent to the API and stored in neither state nor plans. The team can mark as sensitive whichever values it wants out of the comments.